**I denied `ToolSearch` in Claude Code, so my gateway should never see `defer_loading` again. Correct?**

Not necessarily. `ToolSearch` is the Claude Code tool behind tool search, the on-demand loading of deferred MCP tools. You can disable it with a deny rule:

```json
{
  "permissions": {
    "deny": ["ToolSearch"]
  }
}
```

Omitting it from `--tools` has the same effect. Either way, MCP tools load upfront. A request may nevertheless include a placeholder `defer_loading` entry, and an LLM gateway may reject it. On v2.1.305 or later, Claude Code can retry a request without tool search after a `400` or `422` from a gateway.